**Which Claude models work with service tiers?**

On the Claude API, service tiers are supported for seven models:

- Claude Fable 5: `claude-fable-5`
- Claude Opus 4.8: `claude-opus-4-8`
- Claude Opus 4.7: `claude-opus-4-7`
- Claude Opus 4.6: `claude-opus-4-6`
- Claude Opus 4.5: `claude-opus-4-5-20251101`
- Claude Sonnet 4.6: `claude-sonnet-4-6`
- Claude Haiku 4.5: `claude-haiku-4-5-20251001`

Support comes through the Messages API; service tiers are not available in Managed Agents. Choosing a listed model isn't enough to get Priority Tier, the tier whose requests are prioritized over all others. It also takes an existing capacity commitment, which covers a specific model version. Service tiers are legacy, and those commitments can no longer be purchased.